# Decision guide: can this workload use a message thread?

Message Threads, a beta feature of the Claude Messages API enabled with the header `message-threads-2026-08-12`, stores a conversation briefly on the server so that later requests send only new messages through the `thread` field. Several features and organization settings don't work with it. Go through these questions before adding `thread` to a request.

**Does your organization have HIPAA readiness or Inference hooks enabled?** If either is on, threads are not supported. Send the full conversation on each request with no `thread`.

**Do the requests go through Message Batches?** Batches and threads can't be combined, so batch requests leave `thread` out.

**Does the loop rely on context editing?** Threads accept just one form of it, `clear_thinking_20251015` with `keep: "all"`. Any other context editing means going without a thread.

**Does the loop rely on compaction?** Threads don't support it, and compaction on demand is included in that. A request with `thread` gets a 400 when it sets the `compaction` parameter, and also when it sends a `compaction` block with the `compact-2026-09-04` beta header. A thread can still work if you summarize in your own code: send the summary as an ordinary message in a new create request (`"thread": {"type": "create"}`), along with `system` and `tools`.

**Must this traffic use only ZDR eligible features?** Message threads are not ZDR eligible. Using them has no effect on your use of other features that are ZDR eligible.